After a merger, two ski resort operators are combining their booking systems. One company runs on Microsoft's cloud, the other on Google's, and a legacy service still lives on AWS. The lead engineer wants to know whether a trip-planning chat built on Claude would count as experimental in any of those places.

The Messages API, which gives direct prompting access to Claude, has stable status on every platform where it is listed:

- Claude API
- Amazon Bedrock
- Amazon Bedrock (bedrock-runtime)
- Claude Platform on AWS
- Claude Models on Google Cloud (Anthropic managed)
- Claude Models on Google Cloud (Google managed)
- Microsoft Foundry

The Microsoft side can use Microsoft Foundry, the Google side has two options, and the AWS service has three. Stable status describes the Messages API itself. Message threads, one of its features, are in beta.